The synthesize-research skill in Anthropic's product-management plugin recommends presenting combined evidence, meaning a statement that pairs a quantitative figure with its qualitative explanation. Its sample wording is: "47% of surveyed users report difficulty with X (survey), and interviews reveal this is because Y (qualitative finding)." The percentage is illustrative, and X and Y are placeholders. The survey supplies the size of the difficulty, and the interviews supply the reason for it.